**If a server advertises the MCP skills extension, am I free to call `resources/directory/read` on it?**

No. Under SEP-2640, the MCP Skills Extension (Final, created 2026-04-23), declaring `io.modelcontextprotocol/skills` commits a server to `skills/list` and `skills/get`. Directory listing is a separate opt-in, controlled by a boolean setting named `directoryRead` that defaults to `false`. Look for it in the server's capabilities:

```json
{
  "capabilities": {
    "extensions": {
      "io.modelcontextprotocol/skills": {
        "directoryRead": true
      }
    }
  }
}
```

An empty object in that position means the server supports the extension with no optional features. Clients MUST NOT call `resources/directory/read` unless the server has declared `directoryRead: true`, so check the value before your client offers folder browsing.